While designing a database table for a construction-bid estimating product, a developer wants a constraint on the column that records where each contractor's approval from Anthropic stands. She has guessed at values such as "approved" and "denied" and needs the real list.

Her company offers Enterprise Frontier Safeguards (EFS) on Claude Platform, so the value comes from the customer's user profile, retrieved with `GET /v1/user_profiles/{id}`. Inside the profile's `programs.efs` object, the `status` field takes one of three values: `pending`, `active`, or `rejected`. An approved profile shows `"status": "active"`.

Those three strings belong in the constraint. They should be kept apart from the `status` of each entry under `programs.efs.features`, which uses a different pair, `active` or `inactive`. A list call can't supply the column, because listing user profiles returns `programs.efs` as `null`.